The developer of a code-migration tool for a logistics dashboard assumes that the bigger model always writes more and reads more, so she never tests Claude Opus 5.5 against Claude Sonnet 5.5.

The effort setting on Claude Platform, which trades cost for intelligence per request, changes that picture. On Anthropic's 478-problem SWE-bench Pro subset, a coding benchmark, Claude Opus 5.5 at `low` effort did less work on each task than Claude Sonnet 5.5 at its default effort, `high`. Opus 5.5 produced a little over half of Sonnet 5.5's output tokens and a little over a third of its cache reads, meaning prompt tokens served from the prompt cache.

Per-token prices alone therefore cannot tell her which option is cheaper. She should add Claude Opus 5.5 at `low` to her comparison and calculate cost per completed task for each configuration on her own migrations.